**Delete Service Account Workspace Member (Claude API)**

Delete Service Account Workspace Member is the Claude API endpoint that removes a service account from a workspace. It uses the HTTP DELETE method, and both the workspace and the service account are identified in the URL path:

```
DELETE /v1/organizations/workspaces/{workspace_id}/service_accounts/{service_account_id}
```

Callers authenticate with an OAuth access token that has the `org:admin` scope, because Admin API keys are not accepted. Removal from the default workspace is an exception, since a service account's implicit membership there persists.